Logs for a birdsong-identification app record a project identifier from each Claude API response. Amara compares those values with a list that her admin script pulled, and one identifier, seen on the oldest service's traffic, matches nothing in the list.

A likely match is the default workspace, which every organization on Claude Platform has. It carries a `wrkspc_` ID like any other workspace, and API responses report that ID in the `anthropic-workspace-id` header. List Workspaces in the Admin API, however, leaves the default workspace out unless the request passes `include_default=true`. Amara can add that parameter to her script's call. For a quick check with no code, the **ID** column on the Workspaces page of the Claude Console, at `platform.claude.com/settings/workspaces`, shows workspace IDs, and that page lists the default workspace too.